Nobody watches the output of a nightly job that asks Claude to write a digest, so a non-streaming call can look like the natural choice. The better default in the Claude API Python SDK is to stream anyway, since that protects the request against timeouts. The job does not need an event loop or a loop over text chunks. It opens `client.messages.stream()` and takes the whole response from `.get_final_message()`.

```python
with client.messages.stream(
    model="claude-opus-5-6",
    max_tokens=64000,
    messages=[{"role": "user", "content": "Write a digest of these notes: ..."}]
) as stream:
    digest = stream.get_final_message()
```